**Our middleware merges all operator instructions into one place before calling Claude Sonnet 5.6. Halfway through a session an app sent the message below. Is folding it into `system` harmless?**

```json
{
  "role": "system",
  "content": "Plan mode is off. You can edit files."
}
```

No. Claude Sonnet 5.6 has preserved thinking, and moving a `role: "system"` message from the conversation into the Claude API's top-level `system` field invalidates the thinking that the conversation already contains. The top-level system prompt is meant to stay the same on every request. Once it changes, the request fails the prefix check and can get a 400 error. The app put this instruction in `messages` so that it could update Claude without touching the system prompt, so forward the message where the app placed it.